**Zoom Video SDK for Web: the lifecycle order**

The Zoom Video SDK for Web, a JavaScript library for custom video sessions in the browser, has a strict five-step lifecycle. The video-sdk/web skill of the Zoom plugin, in Anthropic's knowledge-work-plugins repository, lists the steps as create the client, initialize, join the session, get the media stream, and start media. The skill warns that violating this order causes silent failures.

```
1. Create client:     client = ZoomVideo.createClient()
2. Initialize:        await client.init('en-US', 'Global', options)
3. Join session:      await client.join(topic, signature, userName, password)
4. Get stream:        stream = client.getMediaStream()  ← ONLY AFTER JOIN
5. Start media:       await stream.startVideo() / await stream.startAudio()
```